# Briefing: deadline and status tracking in Claude for Legal

Several named agents in Anthropic's Claude for Legal repository deal with dates and open items. Some are started with a slash command, and others are scheduled agents with no command.

**Entity filings.** Running `/corporate-legal:entity-compliance` starts the Entity Compliance Tracker in the `corporate-legal` plugin. It works out filing deadlines across entity types and jurisdictions and performs health audits.

**Deal close.** The same plugin's Closing Checklist Driver, at `/corporate-legal:closing-checklist`, follows whatever is blocking close: every condition, consent, document and filing. The scheduled Data Room Watcher posts closing checklist status and monitors the virtual data room (VDR) for new uploads. After closing, Integration Runbook, at `/corporate-legal:integration-management`, supplies a phased integration plan that includes weekly status and consent tracking.

**Employee leave.** In `employment-legal`, Leave Tracker runs on a schedule. It watches open leaves, their FMLA, CFRA, PFL and ADA deadlines (federal family and medical leave, California family rights leave, paid family leave and disability law), and issues alerts at decision points.

**Privacy requests.** A data subject access request (DSAR) carries statutory timelines. DSAR Responder in `privacy-legal`, invoked with `/privacy-legal:dsar-response`, drafts both the acknowledgment and the substantive response within them. The plugin's DPA Reviewer, at `/privacy-legal:dpa-review`, is a review agent instead, and it reads a data processing agreement against the team's playbook as controller or processor.

The repository describes every output as a draft that a lawyer reviews, verifies and takes professional responsibility for.